**Our office has years of old static forms. My understanding is that Claude only builds fillable PDFs from scratch, so I'd have to describe each one again. True?**

That isn't the case. You can convert existing static forms into interactive PDFs by uploading them to Claude and having it make batch edits that add interactive elements. Those are the parts people use in a PDF reader, such as fields to type in, dropdowns and checkboxes.

Begin with your default model. In the model menu, lower the effort level for faster answers on simple forms, or raise it for complex layouts. Download each converted PDF and test its fields before sharing it, because the preview in chat shows the visual design.